A man sits down across from a law student holding a crumpled letter from his landlord. He cannot say what kind of lawyer he needs, and the student is unsure how to begin. Step 1 of the `/legal-clinic:client-intake` workflow, in Anthropic's legal-clinic plugin (anthropics/claude-for-legal), is practice area routing, and it assumes that clients know their problem but may not know the legal category. The intake therefore opens with a plain question:

"Tell me what's going on — what brought you to the clinic today?"

The answer determines which intake template is used. If the clinic handles multiple areas and the problem spans them, all relevant areas are noted. The skill's examples are a housing client who mentions immigration status and a family client who mentions domestic violence, and it calls this cross-area issue spotting "a feature, not a bug."